The automatic import of earlier third-party sessions in Claude Desktop on third-party (3P) includes designs and decks in version 7.37095.0 or later. A Claude Desktop export includes them in 18.19841.0 or later. Both leave out the design systems that users added on the computer, which are the folders of brand files that Claude follows when it makes designs and slides. To use those design systems on a new device, users add them again there.